Priya leads a small backend team and is pairing with a new hire. Claude Code has just finished fixing a failing build, and the new hire asks how it got there. Priya wants more detail on screen than the normal display gives, and she nearly asks Claude to retell its steps.

A shortcut shows the record itself. Ctrl + O in Claude Code expands the display to the verbose, full transcript view. The transcript is the right place to look, because each tool call appears in it. A tool is a capability that Claude can invoke, such as reading a file, editing, running bash or searching the web. The two of them can read through what happened during the fix. Since shortcuts vary slightly by terminal and IDE, `?` gives the exact list for Priya's environment.